`POST /v1/organizations/plugins/{plugin_id}/installation_settings/{target}` in the Claude Enterprise Plugins API sets the installation setting of one target (the organization or a group) for an organization-owned plugin. It creates the setting or changes the existing value, then returns the setting. The body has a single field, `installation_preference`, which is mandatory and takes `required`, `auto_install`, `available`, or `not_available`. Sending the value the target already holds changes nothing. The `write:plugins` scope is required.